**Can my spawn-runner hook on a Claude Code self-hosted runner tell why it was invoked?**

Yes, when a reason was sent. Claude Code 2.1.318 added `CLAUDE_RUNNER_SPAWN_REASON` to the environment of the orchestrator's spawn-runner hook. The variable says why Anthropic sent the request, and the changelog gives `runner_lost` and `resumed` as example values. Those two are examples rather than a complete list. When Anthropic sent no reason, the variable is unset, so a hook that reads `CLAUDE_RUNNER_SPAWN_REASON` should handle its absence as well as its values.